**Q: Commands for the low and max runs of a Claude Code effort comparison?**

Use the `--effort` flag, which sets the effort level (how many resources the model spends on the task) for that session only. Starting from an empty folder outside any repo, the low run is:

```bash
mkdir effort-low && cd effort-low && claude --effort low
```

The max run comes last, after a default-level run in a sibling folder, so it steps up one directory first:

```bash
cd .. && mkdir effort-max && cd effort-max && claude --effort max
```

Each command gives its run a new empty folder and a fresh session. One exception applies on Enterprise plans: an admin can set a maximum effort level per model. If you request a level above that cap with `--effort`, Claude Code runs at the cap and tells you so.